**Q: I assume I should clean up a data subject's request before pasting it into the privacy-legal dsar-response skill. Is that correct?**

Yes. A Data Subject Access Request (DSAR) will contain the data subject's personally identifiable information (PII), and the dsar-response skill in Anthropic's claude-for-legal repository gives three warnings to follow before pasting one.

First, confirm that your session and your output storage meet your data-handling requirements. Second, redact anything you don't need; the skill's examples are ID attachments and unrelated email threads. Third, do not store the subject's name in filenames. Once those are handled, the request email is pasted after the `/privacy-legal:dsar-response` command, which also accepts a description of the request in place of the text.